**Q: Two credentials in our secrets manager, one for EFS onboarding calls. Which one do the bucket and workspace steps take?**

Not the onboarding one. When you offer Enterprise Frontier Safeguards (EFS) to customers on Claude Platform and use the Admin API instead of the Claude Console, connecting your bucket and creating your EFS workspace both follow the Admin API steps for customer-owned storage. Those requests need a credential obtained through the "Authenticate your requests" procedure. The credential you use for onboarding calls is a different one and isn't the right choice here. If all of your customers hold their own key and bucket, you skip these two steps entirely.